**Our support bot went silent mid-ticket at its spending cap. How do we get it working again?**

*It's a Claude Managed Agents session showing `budget_reached`. I tried resending the customer's last message and then an interrupt. Neither one woke it up.*

Sending events won't help, because no event resumes a session paused at its budget cap. The fix is an update to the session's budget, and there are two ways to do it. You can set the budget to a value above the list cost the session has consumed so far, or you can remove the limit with this value:

```json
{ "budget": null }
```

As soon as the platform accepts that update, the paused work continues automatically. You don't need to send a message or any other event afterward to restart the agent.